The platform team at Leila's company needs github.com and npm from Claude Code's sandbox, while the data team needs a different list of domains. As administrator, she looks for a way to write both cases into the single `managed-settings.json` she already rolled out. Claude Code managed settings don't split that way: one deployed file applies to every machine or account it reaches, so both teams would get the same values.

To give the data team its own values, Leila deploys a different file or profile to that group, and keeps the original for everyone else. Organizations on an Enterprise plan have a second option. In server-managed settings, the route that delivers the same JSON from the claude.ai console, a group can be given its own configuration in place of a separately deployed file or profile.